Surveyors at a drone mapping company let Claude sessions write processed map files onto their laptops and onto machines the company runs itself. Once a site job wraps up, a developer's script removes the job's claude.ai project. Weeks later, a surveyor opened a stale map from that job, still sitting in a local folder.

The script uses Delete project from the Compliance API, offered to Claude Enterprise organizations. Deleting a project in the new projects experience stops a running session, but it does not reach files that sessions left on users' computers. Files left on self-hosted runners remain in the same way.

Clearing those files is work outside this call. The developer added a separate step to the job-closing routine covering both laptops and runners, and the script's summary no longer counts those files as removed.